A newsroom runs a nightly job that tags archive articles through the Claude API. The job already has an identity from SPIRE, the reference implementation of the SPIFFE workload identity standard, and its developer wants the job to authenticate with that identity.

Anthropic's Workload Identity Federation supports this. With the SPIRE OIDC Discovery Provider running at a public HTTPS URL, three steps connect the two systems:

1. Register the provider's discovery URL as a federation issuer. Anthropic fetches signing keys through that issuer's discovery document.
2. Write a federation rule that matches the job's SPIFFE ID, a URI of the form `spiffe://<trust-domain>/<path>`.
3. Have the job present its JWT-SVID, the signed token that SPIRE issues, to Anthropic's token-exchange endpoint.

The job requests its JWT-SVID with the audience `https://api.anthropic.com`, and the token's `iss` must equal the registered `issuer_url`.